`AnthropicVertex` is the Anthropic client SDK's entry point for Claude Models on Google Cloud (Google managed) in Python and TypeScript. The other SDK languages provide the same support under their own names:

| Language | Name |
| :---- | :---- |
| C# | `AnthropicVertexClient` |
| Go | `vertex.WithGoogleAuth()` |
| Java | `VertexBackend` |
| PHP | `Anthropic\Vertex\Client` |
| Ruby | `Anthropic::VertexClient` |
| Rust | `vertex::Client` |